**`ANTHROPIC_WORK_SECRET` comes from stdin, not from the poller's variables**

`ANTHROPIC_WORK_SECRET` carries the secret that Anthropic issues for a Claude Managed Agents (beta) session into a self-hosted sandbox. The `ant beta:worker poll --on-work` poller doesn't set this variable. It delivers the claimed work item as JSON on the spawn script's standard input, and the script extracts the `secret` field:

```bash
ANTHROPIC_WORK_SECRET="$(jq -r '.secret // empty')"
export ANTHROPIC_WORK_SECRET
```

Because these lines call `jq`, the poller host needs it installed. Never log the value.